No exception was raised, the logs look clean, and still a museum audio-guide builder got back 11 exhibit photos after asking for 12. The developer had sent a Claude Files API list request with `ids[]` query parameters, which look up a known set of file IDs in one call, and expected a bad ID to cause a failure.

The API treats this case silently. When an ID passed in `ids[]` doesn't resolve to a file in your workspace, that ID is left out of the response's `data`, and no error is returned. Error handling alone therefore never reveals the gap. The twelfth photo isn't waiting on another page either, because an `ids[]` response is always a single page with `next_page` set to `null`. To find the omitted ID, the builder compares the IDs returned in `data` against the IDs it requested. Whatever was requested but not returned is the missing one.